At a manufacturing company, the design department bought its own Claude Team plan last year using company email addresses. The company now has Claude Enterprise, and IT administrator Oleg expects to sweep every existing account on the domain into the new workspace in one move, the designers included.

Domain claiming handles only part of that. This Enterprise-only feature lets an admin discover, claim and migrate existing personal accounts on a verified company domain, and it can claim individual accounts only: Free, Pro and Max. Claiming Team plan accounts isn't supported.

Oleg can use a domain claim for the employees who hold Free, Pro or Max accounts on the verified domain. He shouldn't count the design department's Team plan accounts as part of that migration.